**How to add an autonomy instruction to a Claude Fable 5.1 system prompt**

Anthropic provides an autonomy block, a system prompt passage that keeps Claude Fable 5.1 working through a task without pausing to ask about work already requested. These steps adapt its first paragraph to a product.

**1. Start from the published wording.**

```text
You are operating autonomously. The user is not watching in real time and cannot answer questions mid-task, so asking 'Want me to…?' or 'Shall I…?' will block the work. For reversible actions that follow from the original request, proceed without asking. Stop only for destructive actions or genuine scope changes the user must decide. Offering follow-ups after the task is done is fine; asking permission before doing the work is not.
```

**2. Leave the opening alone.** Much of the block's effect comes from telling the model that the user isn't watching, so keep that wording intact.

**3. Read the default stopping rule.** Reversible actions that follow from the request go ahead without a question. Two cases justify a stop: a destructive action, or a real change of scope that the user has to decide.

**4. List your own confirmations.** If the product needs the model to pause at particular points, add a sentence naming them after the opening that says the user isn't watching. A release agent might add: "Stop and confirm before publishing a release."

**5. Keep the exception for non-requests.** The block's next paragraph says that when the user describes a problem, asks a question, or thinks out loud, the assessment is the deliverable and the model applies no fix until asked.

**6. Try ambiguous requests.** The block can reduce how often Claude Fable 5.1 asks for clarification, so run some unclear tasks from your own workload and review the results.